A hobbyist publishes a free haiku-of-the-day bot and fears that a viral post could run up a large bill. His workaround is a nightly script that totals costs and emails him.

Claude Platform can enforce a ceiling directly. An organization can set its own monthly spend limit below its usage tier's cap:

1. Open Spend limits in the Claude Console at `platform.claude.com/spending/spend-limits`.
2. Beside the organization's **Monthly spend limit**, click **Adjust limit** or **Set limit**.
3. Enter the new value.

The value cannot exceed the current tier's cap, which is $500 USD on the Start tier, so he might enter $40. Once usage reaches the limit he set, Claude API requests return HTTP 400 with error type `invalid_request_error`, and the bot should handle that response.